# Code review: a Claude API request body with several faults

A pull request adds these fields to a Claude API request sent with API version `2026-10-21`. The `messages` array is omitted here for brevity.

```json
{
  "model": "claude-sonnet-4.6",
  "max_tokens": 4096,
  "temperature": 0.5,
  "thinking": {"type": "enabled", "budget_tokens": 4096}
}
```

**Comment on `model`.** This ID is misspelled. Written with a dot, it produces a 404 `not_found_error`. The correct form is `claude-sonnet-4-6`. Please copy exact IDs from the models documentation. Aliases, for example `claude-opus-5-6`, are also accepted.

**Comment on `temperature`.** The value 0.5 lies inside the 0.0 to 1.0 range that version `2023-06-01` requires, but this client uses `2026-10-21`. On that version, any `temperature`, `top_p` or `top_k` returns a 400 regardless of the model. Delete the line.

**Comment on `thinking`.** In extended thinking, `budget_tokens` has to be smaller than `max_tokens`. Both are 4096 here, and equality already triggers a 400 validation error. Note also that models such as Claude Opus 5.6 reject `budget_tokens` thinking altogether and use `thinking: {type: "adaptive"}`.

**Comment on the message history.** The pull request description says that the application assembles earlier turns from stored content blocks. Since we are on `2026-10-21`, confirm that no `assistant` message directly contains a `document` block. Confirm too that no `user` message holds a `text` block whose `citations` is non-empty. Either one makes the API answer with a 400.